Printing Claude's reply as it is generated requires picking the text fragments out of all the events in a stream. For the C# SDK's tool runner (beta), whose `runner.Streaming()` streams supply each `streamEvent`, an event qualifies when it is a content block delta and that delta carries text. One `if` statement tests both conditions by chaining `TryPickContentBlockDelta` with `Delta.TryPickText`, after which you write `textDelta.Text`.

```csharp
if (
    streamEvent.TryPickContentBlockDelta(out var deltaEvent)
    && deltaEvent.Delta.TryPickText(out var textDelta)
)
{
    Console.Write(textDelta.Text);
}
```